While reviewing a hospital feed, a coding specialist spots a field for where care was delivered that has no home in the target tables. She would also like to rename one existing column to match her team's vocabulary.

The fraud-detection skill in anthropics/healthcare allows the addition and forbids the rename. Its LOAD-CLAIMS guide makes schema extension additive only. When a payer's source carries a field that detectors could use but `claims-schema.sql` lacks, such as `place_of_service`, `taxonomy_code` or `drg`, Claude proposes a statement of this form:

```sql
ALTER TABLE … ADD COLUMN …
```

It appends the statement to `claims-schema.sql` with a comment and notes the change in `mapping.md`, the payer's column-mapping document. An existing column is never renamed or dropped, because the detectors depend on the names.